Leila teaches physical chemistry and wants a reference point for how AI models are tested on specialist knowledge, ideally one with a human score beside it.

GPQA fits her question. It is one of four science benchmarks, or standard tests for AI models, described in the Claude Academy course AI Fluency for Scientists (beta). GPQA tests expert knowledge. The model has to answer 448 multiple-choice questions in biology, physics and chemistry.

The human comparison is also available: PhD-level experts scored 65% in their own field. Leila can hold a model's GPQA percentage against that figure. She should keep the course's caution in mind, which is that a score only tells you about what the benchmark tests, and here that is expert knowledge in multiple-choice form.